A solar installer's quoting tool started as a chat on Claude Platform on AWS, and the next release adds an agent that revises proposals over many steps. The developer keeps one configuration file of allowed models and wonders whether chat and agent need separate entries to keep earlier reasoning in play.

They can share one. Preserved thinking, which determines which thinking blocks from earlier turns a model can use, covers the same seven models on Claude Platform on AWS in the Messages API and in Managed Agents:

- Claude Fable 5.2
- Claude Fable 5.1
- Claude Opus 5.6
- Claude Opus 5.5
- Claude Sonnet 5.6
- Claude Sonnet 5.5
- Claude Haiku 5.5

It is always on for these models. The Claude API's list of nine shouldn't be pasted in, because its two Claude Mythos models, 5.2 and 5.1, aren't listed with preserved thinking on this platform.